**Q: Oversized uploads are always rejected under file checks, right? So big files can't be a gap.**

They can be a gap. With file checks (beta for Claude Enterprise, covering some uploads on claude.ai), a covered file above your organization's size limit produces no file frame, the request that your AI security server would evaluate. Your server never checks that file.

Anthropic refuses such a file by default, but it doesn't refuse it in three cases:

- in shadow mode
- outside the rollout percentage
- under **Allow with no check**

In any of those cases, the large file goes through unchecked, with no frame sent and no verdict from your server.